A network engineer is mapping how Claude Code handles HTTP redirects when it talks to MCP servers and connectors. One of her company's connectors has a server that issues redirects, and she wants to know whether version 2.1.299 breaks it.

Claude Code 2.1.299 made two changes. Requests to claude.ai's connector proxy and to Anthropic-hosted MCP servers no longer follow HTTP redirects. Also, MCP requests in cloud and self-hosted runner sessions no longer follow HTTP redirects from the session's MCP proxy.

The first change carries the exception she is looking for: redirects by a connector's own server are unaffected. What stops being followed are redirects on requests to claude.ai's connector proxy or an Anthropic-hosted MCP server, and, in cloud and self-hosted runner sessions, redirects coming from the session's MCP proxy.